# When provided MCP servers connect in Claude Code

A *provided server* is a remote MCP server that an organization gives to every Claude Code user through the `managedMcpServers` managed setting, available in Claude Code v2.1.259 or later. The moment such a server connects depends on how the setting reaches the machine and on the kind of session.

## Delivery through server-managed settings

Two starting states matter. If the machine has settings cached from earlier use, the cached `managedMcpServers` value is not used right away. Claude Code withholds it until the server confirms the settings for the current session, and MCP server loading waits on that confirmation. A failed confirmation does not stop the session: it runs without the provided servers, and `/status` states that they are withheld.

If the machine is on its first launch, nothing is cached. An interactive session that begins ahead of the settings connects the provided servers the moment the settings arrive. A `claude -p` run that is already under way may complete without ever having them.

## Delivery with gateway sign-in

Gateway sign-in removes both effects. The policy is loaded before the session begins, so provided servers are neither held up by a confirmation step nor missed on a first launch.

## Edits during a session

Interactive sessions that are already open follow the administrator's changes to the key:

| Edit | Effect on a running interactive session |
| :- | :- |
| Server added | Connects once the updated settings arrive, with no restart |
| Entry changed | Reconnects using the new definition |
| Server removed | Disconnects after the session reads the changed settings |

Removal has one exception. A non-interactive (`-p`) run holds on to a removed server until that run ends.